**Why would a role change need a groups scope?**

*I'm provisioning a least-privilege key for a job that moves Claude Enterprise members to `managed`. It never edits a group, so surely `write:members` covers it?*

It does not; the key needs `write:rbac_groups` too. A member with the `managed` role has permissions granted through the custom roles attached to their groups, and for that reason the Admin API asks for the group write scope on top of `write:members`. The requirement holds wherever you assign `managed`, on a role update or on invite creation.

With both scopes on the Enterprise Admin API key, the Python SDK call is:

```python
client = anthropic.Anthropic()

user = client.organization.users.update("user_01AbCdEfGhIjKlMnOpQrSt", role="managed")
```